**Why an old `stable` or `draft` directory did not decide an MCP extension's stage**

Before stages were defined, directory names in Model Context Protocol (MCP) extension repositories meant different things. In `ext-skills`, `specification/stable/` marked only the released revision, and that specification now belongs in `specification/beta/`. In `ext-auth`, `specification/draft/` held a different extension from the one in `specification/stable/`. Both were judged Stable, both go under `specification/stable/` with separate `draft/` directories, and the repository still hosts several extensions. SEP-3392, created 2026-09-25 and titled Extension Lifecycle, made these assignments.